`SaveToRawYUVFile` is the helper that writes each YUV420 frame to disk in the Zoom plugin's raw video capture guide for the Windows Meeting SDK. It opens `output.yuv` with `std::ios::out | std::ios::binary | std::ios::app`, so frames are appended in binary, and writes the planes in the order Y, U, V. The Y plane is width × height bytes, and U and V are each a quarter of that.

```cpp
std::ofstream outputFile("output.yuv", std::ios::out | std::ios::binary | std::ios::app);
size_t ySize = data->GetStreamWidth() * data->GetStreamHeight();
size_t uvSize = ySize / 4;
outputFile.write(data->GetYBuffer(), ySize);
outputFile.write(data->GetUBuffer(), uvSize);
outputFile.write(data->GetVBuffer(), uvSize);
```